A sample output is a model of the result, included in the prompt so Claude can see what is wanted. Providing one is called constraining with examples, and it is more effective than abstract instructions about format. A developer seeking consistent responses should therefore show the layout rather than only describe it. Anthropic's market-intelligence prompt does so with an XML sample for a competitor profile. One exception applies: for JSON that follows a schema, use structured outputs instead, unless the task needs more flexibility than a schema allows.